An infrastructure operator has been handed a rack of AMD Instinct GPUs and two assignments: get a large language model answering requests, and then make it handle more of them. Two tool names keep appearing in her notes, and she is unsure which one belongs to which job.

The AMD Skills plugin, AMD's bundle of verified Agent Skills in the Claude marketplace, pairs each job with its own tool. For serving large language models on AMD Instinct GPUs, the plugin uses vLLM. For optimizing inference throughput, meaning how much work a running model gets through, it uses Hyperloom. Her first assignment therefore falls to the vLLM serving skill, and her second falls to Hyperloom. Both are part of the same plugin, which is listed at claude.com/marketplace/plugins/amd-skills.